Implementing code in parallel brings coordination challenges that exploring in parallel does not. A PR review, a study of a library or a bug investigation has clear edges and involves no code writing, so several Claude Code instances can work on it at once and show what parallel exploration is worth. For that reason, these are the recommended starting tasks for anyone new to agent teams, the experimental Claude Code feature, turned on with `CLAUDE_CODE_EXPERIMENTAL_AGENT_TEAMS=1`, in which a lead session directs teammates.